**An interactive explainer or an editable write-up**

Leila teaches statistics. One day she asks Claude Code for an explanation of sampling with a slider students can drag. Another day she asks for a syllabus draft that three colleagues will keep revising. She wants each result in a form suited to its use.

The Artifact tool in Claude Code chooses between two forms, a page and a document. Claude Code 2.1.311 (October 26, 2026) improved that choice. Explainers and visual or interactive work become artifact pages, while documents are for writing that people keep editing or pass around. By that rule, Leila's sampling explainer with its slider is an artifact page, since it is both an explainer and interactive. Her syllabus is a document, since colleagues will pass it around and keep editing it.